`max_content_tokens` is an optional parameter of the Claude API's web fetch tool. It limits the amount of fetched content included in Claude's context, and the tool truncates content that exceeds the limit. The parameter helps control token usage when Claude fetches large documents. Claude Managed Agents accepts it too, on the `web_fetch` entry of the agent toolset.

```json
{
  "type": "web_fetch_20250910",
  "name": "web_fetch",
  "max_content_tokens": 100000
}
```